**Q: Where's the form to get my MCP connector Verified in the Claude directory? I've looked all over the developer portal.**

You haven't missed it, because no such form exists. There's no application for the **Verified** label on a connector listing, so a developer can't apply to have a published connector made Verified. A published MCP connector carries the **Community** label by default in the directory that claude.ai, the Claude desktop and mobile apps, and Cowork share.

If you need to reach Anthropic about your connector submission for another reason, email `mcp-review@anthropic.com`. Include the listing's name, the organization you submitted from, and the status that the portal at claude.ai/directory/manage shows.